**Q: New here. I turned on a few skills and plugins in my claude.ai account, but when I start a session on our company's self-hosted setup they're missing. Our platform team says the runners use Bedrock. Is that related?**

Yes, that's the cause. A self-hosted environment runs Claude Code cloud sessions on your organization's own machines through a runner process; the feature is in public beta on Team and Enterprise plans. Your team configured those runners to send model requests to Amazon Bedrock. Sessions set up that way, or set up for Google Cloud's Agent Platform, skip downloading the skills and plugins enabled on a person's claude.ai account. It's one of the ways such sessions differ from sessions that call the Anthropic API, so nothing is wrong with your account settings.